A nonprofit program officer reviewing AI vendors wants to know whether a voice company and its model provider say they share any goals beyond the commercial deal. Anthropic's case study on Hume AI addresses this. Hume's founder, Alan Cowen, said, "Hume and Anthropic are mission-driven, research-based companies with strong scientific cultures and a long-term focus on AI alignment." The case study describes both as committed to research-driven development and responsible AI that prioritizes human wellbeing. It also states a joint aim: to ensure that as voice AI becomes ubiquitous, it optimizes for human wellbeing and builds genuine trust with users. Hume uses Anthropic's Claude in its EVI voice platform.